The row layout of the `/claude-api hillclimb` status table, which tracks rounds of changes to a Claude-powered app, runs as follows: round, change (one line), test, train, s/turn, out toks, tool calls, `$/run`, spend. Round 0 is the baseline. In later rows, the out toks, tool calls and `$/run` cells add a ratio to baseline such as `(1.4×)`, and some cells also carry an `(up)` or `(down)` marker, as in `4.2 (1.4×) (up)` for tool calls.